Amazon Bedrock AgentCore Runtime is the AWS service that runs an agent's built-in tools inside your AWS account for Claude Managed Agents on Amazon Bedrock (beta). It gives every session a container of its own. A second AWS service, Amazon EventBridge Scheduler, also works with the product and can start sessions on a schedule.